**A helper agent ignores the permission setting on its launch call**

Hannah, a platform engineer, upgraded her team's documentation bot. Calls that launch a helper agent still carry `mode: "plan"`, yet the setting no longer makes any difference to how the helper runs.

This is expected behavior in the TypeScript Agent SDK. The `mode` field of `AgentInput`, the input type of the built-in `Agent` tool, is deprecated and ignored on Claude Code v2.1.212 or later. The SDK bundles Claude Code and its version tracks the bundled one, so her upgrade brought the change along.

A subagent, the new agent that the `Agent` tool launches, runs in one of two permission modes: the parent session's mode or the `permissionMode` in the subagent's definition. The subagent inheritance rules decide which one applies. Hannah stops relying on `mode` and reviews the parent session's permission mode and the definition's `permissionMode` against those rules.